Message Batches API results have a fixed retention window on Claude Platform: 29 days. The window is counted from the moment the batch is created, and not from the time its processing ends. A batch is a group of Messages API requests processed asynchronously, and its results are the responses to those requests. An application that needs the responses for longer should retrieve them within the 29 days and keep its own copy.